An API key (or other credentials) for your observability endpoint is one thing to gather ahead of time. Another is the endpoint itself, which has to speak OTLP/HTTP, accept protobuf encoding, and be reachable at an HTTPS URL on port 443. The last concerns who does the work: someone with the admin role in the Claude Console organization, because a developer can view destinations but adding and changing them requires admin. With those three in hand, you can set up OpenTelemetry export from the Claude API by adding a destination.